A developer of a Claude-based subtitle translator keeps a side spreadsheet of response times and output lengths, pasting it next to the eval results after every prompt revision. The goal is simply to see those numbers beside the quality grades.

An eval built with `/claude-api build-eval` can display them directly. Per-case measurements such as latency and output length are called side-channel metrics, and the ones picked for the eval are stored as `perf_fields` in `_state.json`. Each picked metric appears as a column in two places: the report's full viewer, and the status table of hillclimb, which is used to improve the app against the eval over several rounds. Metrics that were not picked show up in neither place. If the developer picks latency and output length but skips tool-call count, both views carry the first two columns and omit the third.